**Q: Two elicitations are outstanding on one MCP task and the first just got answered. Back to `working` now?**

Not yet. In Model Context Protocol proposal SEP-1686 (Tasks, created 2025-10-20), `input_required` is the status of a task whose request is waiting on additional input from the requestor, for example through elicitation or sampling. If multiple related requests are pending, the task SHOULD remain in `input_required` until all of them are resolved. Once the receiver, the party executing the task, has all required responses, the task MAY transition out of `input_required`, typically back to `working`. In your case, wait for the second answer. SEP-1686 documents the experimental tasks feature shipped in the `2025-11-25` specification and is preserved as a historical record.